Both zero data retention and HIPAA readiness extend to the Claude Platform feature that lets Claude attribute answers to text you provide. One caveat comes with the first of these: for Covered Models, zero data retention is subject to restrictions. The feature in question is search results, which a developer uses by sending content blocks of type `search_result`, each with a `source`, a `title` and an array of text blocks.